On a 3D-printing order desk, an agent prepares price estimates, and the developer detects completion by scanning the reply for the word "done". The check misfires whenever the wording changes, and staff see no progress in the meantime.

Claude Managed Agents (beta) solves both problems with events, the messages exchanged between an application and the agent. They stream in real time while the agent works, and `session.status_idle` arrives when it has nothing more to do. In the Python SDK, with a `client` and `session` already created, the stream is opened before the message is sent:

```python
with client.beta.sessions.events.stream(session.id) as stream:
    client.beta.sessions.events.send(
        session.id,
        events=[
            {
                "type": "user.message",
                "content": [
                    {"type": "text", "text": "Write a script that prices a 40 g print"},
                ],
            },
        ],
    )

    for event in stream:
        match event.type:
            case "agent.tool_use":
                print(f"Working: {event.name}")
            case "session.status_idle":
                print("Estimate ready")
                break
```